Running an example that lists the models available on Amazon Bedrock takes one install beyond the Anthropic SDK in five languages. Ruby needs the gem `aws-sdk-bedrock`, and Java needs `software.amazon.awssdk:bedrock`. Go uses `github.com/aws/aws-sdk-go-v2/service/bedrock`, C# uses `AWSSDK.Bedrock`, and TypeScript uses `@aws-sdk/client-bedrock`. Each of these packages is that language's form of AWS's own Bedrock client.